BCP 14, which covers RFC 2119 and RFC 8174, governs how requirement key words are read in the Model Context Protocol (MCP) specification, version 2026-07-28. The key words are "MUST", "MUST NOT", "REQUIRED", "SHALL", "SHALL NOT", "SHOULD", "SHOULD NOT", "RECOMMENDED", "NOT RECOMMENDED", "MAY" and "OPTIONAL". They carry their BCP 14 interpretation when, and only when, they appear in all capitals.